A QA engineer behind a TLS-inspecting proxy has just added `NODE_EXTRA_CA_CERTS`, the variable that points Claude Code at the proxy's root certificate, to the `env` block of `~/.claude/settings.json`. He wonders how to tell whether it worked.

In the Claude Code VS Code extension (version 2.1.307 or later), he runs **Developer: Reload Window** from the Command Palette. Then he tests whichever feature was failing: he starts a dictation recording or opens the **Cloud** tab. If a **Reconnect** button appears, he clicks it.

Should the error come back, guessing at the path isn't necessary. He runs **Claude Code: Show Logs** and searches the log for `NODE_EXTRA_CA_CERTS`. When Claude Code can't use the certificate file, the matching line states the reason, which tells him what to correct.